**How an MCP parameter rule treats lists and objects**

A Claude Code deny or ask rule in the form `mcp__<server>__<tool>(param:value)` also handles parameters that aren't a single value. When Claude sets the parameter to a list of strings, numbers, or Booleans, the rule applies if any element matches. When Claude sets it to an object, or to a list containing an object, the rule applies without checking the value you wrote at all. Settings files accept parameter rules for MCP tools on Claude Code v2.1.352 or later.